Aisha's colleague tests their ticketing server by passing a hosted JSON file's URL. Aisha was instead handed an ID and a secret by the company's login administrator, and she isn't sure where they go.

Both are using the MCP Inspector against an OAuth-protected MCP server, and the Inspector can identify itself in two ways.

The colleague's way is `--client-metadata-url`, the URL of a client metadata document that you host. Its `redirect_uris` must include the Inspector's redirect URI, by default `http://127.0.0.1:6276/oauth/callback`, and the authorization server must be able to fetch the document.

Aisha has a pre-registered client. She registers the redirect URI with the authorization server and passes `--client-id` instead of `--client-metadata-url`. Because her client has a secret, she adds `--client-secret`. A client without a secret leaves that flag out.